**The local marketplace loop in Claude Code**

A Claude Code plugin marketplace, a directory whose `.claude-plugin/marketplace.json` lists plugins, can be built and tested entirely on your own machine before it is hosted. Create the directory and copy a plugin in, write `marketplace.json`, then validate, register, install and confirm from your shell:

```bash
claude plugin validate ./my-marketplace
claude plugin marketplace add ./my-marketplace
claude plugin install my-first-plugin@my-marketplace
claude plugin list
```

Your users go through this same loop after you host the marketplace somewhere they can reach.